Pre-loading for Agent Skills covers metadata and nothing more: at startup, the name and description of every Skill are loaded into Claude's context. The main instruction file, `SKILL.md`, waits until its Skill becomes relevant, and any additional files wait until Claude needs them. As a result, only part of a Skill's content carries an immediate token cost, and the remainder costs context at the point when Claude reads it.